A scrum master named Tomás is building a weekly report. One half lists individual tickets, and the other half shows what is on the team's sprint board. He wonders whether both halves come from the same place.

They come from two APIs with different path prefixes. The Jira endpoint reference in the `jira-api` skill of Anthropic's anthropics/claude-tag-plugins repository places the Jira Cloud Platform API under `/rest/api/3/` and the Jira Agile API under `/rest/agile/1.0/`. Both paths are appended to the site URL, for example `https://your-domain.atlassian.net`. Issue calls such as `GET /rest/api/3/issue/{keyOrId}` belong to the Platform API, while the reference groups boards, sprints and epics under Agile.

For full details, Tomás can read Atlassian's official docs at `https://developer.atlassian.com/cloud/jira/platform/rest/v3/` and `https://developer.atlassian.com/cloud/jira/software/rest/`.